**Certificate option: your own server certificate**

Your own server certificate is the certificate option under which setup for a Claude Enterprise MCP tunnel doesn't run. It is also the option that `kubectl apply` deployments require, so setup doesn't run on those installs. The repairs for running setup again or with a new setup token therefore have no setup run to perform on such an install. For research preview tunnels in claude.ai, the setup repair instructions cover release 3.0.0 or later only.